Before a birdwatching app adds field guides long enough to outgrow a single Claude response, its lead asks two things: how to switch on continuation, and which terms cover it.

The feature is Resumable Messages, which continues a paused response with a resumption token. It is in beta, and a request opts in by sending the header `anthropic-beta: resumption-2026-10-08` together with a `resumption` parameter of type `enabled`. In the Python SDK:

```python
import anthropic

client = anthropic.Anthropic()

with client.beta.messages.stream(
    model="claude-opus-5-6",
    max_tokens=32768,
    messages=[{"role": "user", "content": "Write a 20,000-word field guide to shorebirds."}],
    resumption={"type": "enabled"},
    betas=["resumption-2026-10-08"],
) as stream:
    response = stream.get_final_message()
```

On terms, Resumable Messages is provided as a beta feature under the customer's agreement with Anthropic, for example the Commercial Terms of Service, and under the Beta Services section of the Service Specific Terms.